Forty-two additions, with nothing changed or destroyed, is what to check for before approving the first Terraform apply for Enterprise Frontier Safeguards (beta) customer-owned storage on Google Cloud. A mismatch calls for answering `no`, overwriting the setup file with a fresh download, and running `terraform init` and `terraform apply` once more. A second mismatch goes to the Anthropic account team. The file in question is `customer-bucket-setup-gcs.tf`, and the line that earns a `yes` reads:

```
Plan: 42 to add, 0 to change, 0 to destroy.
```